**Turning off the Claude Code survey for a single session**

To suppress the session quality survey for just one Claude Code session, set an environment variable to `1`:

```bash
CLAUDE_CODE_DISABLE_FEEDBACK_SURVEY=1
```

This wins over any configured rate. If no rate has been configured, the probability comes from Anthropic's remote setting, or from a built-in `0.005` on the platforms that remote configuration doesn't reach: Amazon Bedrock, Google Cloud's Agent Platform and Microsoft Foundry. The settings key that replaces those defaults is `feedbackSurveyRate`.